Editing an issue's description in Canopy happens in a markdown editor that has a preview toggle and saves automatically on blur, meaning when the field loses focus. Nearby are the editable summary, a status dropdown, and activity split into All, Comments and History tabs, with @ mentions that autocomplete user names. These parts belong to a 680px panel sliding in from the right, replaced by a modal overlay on smaller screens: the issue detail panel specified for this JIRA-like app in `prompts/canopy/BUILD_PLAN.md`, in Anthropic's archived anthropics/riv2025-long-horizon-coding-agent-demo repository.